**Stopping scheduled tasks from leaving users' computers**

An admin who wants scheduled tasks to stay local through a Claude Desktop migration to Claude Enterprise has to act before anyone's first sign-in. Acting late leaves already-moved tasks halted in the cloud while their local copies stay paused. The setting also carries a cost: members lose cloud tasks triggered by a schedule or a webhook, in Claude and in Claude Code alike. The control to switch off is the **Scheduled tasks** toggle, found under **Organization settings > Capabilities**.